Curators at a museum draft audio-guide scripts with Claude, resending the same exhibit catalogue each time. The developer budgets space by visible words alone and marks the reasoning block as the point where reuse should end. Those requests come back with a 400:

```text
messages.{i}.content.{j}.thinking.cache_control: Extra inputs are not permitted
```

Thinking, Claude's reasoning before an answer, affects two things on Claude Platform. It counts against the context window, the space a conversation must fit in, so a budget based on visible text misses it. It also interacts with the prompt cache, which reuses repeated input: some things invalidate that cache in requests that use thinking.

The error is fixed by moving `cache_control` to a later block, and the thinking before it is cached with it. To measure the reasoning, the developer reads `usage.output_tokens_details.thinking_tokens`. Anthropic's reference on thinking context and caching covers what invalidates the cache.